**If I save a note through the Graphify plugin for Claude, it shows up in recall right away, correct?**

Not necessarily. Graphify's repository memory lets you recall decisions and constraints saved earlier and explicitly save a new note for future work, but a saved note may have to go through workspace review before normal recall returns it. A note you just saved and can't yet find may be waiting on that review. Your workspace plan matters too, because Graphify's memory features depend on it. The plugin's tool list includes `remember`, `recall` and `memories_about`.